# Comparison: Claude Code requests that can reuse an existing cached prefix

The prompt cache in Claude Code matches the opening portion of a request, its prefix, against content the API recently processed. Requests that begin with the same content as an earlier one can read that content from cache. Five kinds of request are arranged to take advantage of this.

| Request | Cached content involved | How the match is kept |
| - | - | - |
| Fork | The parent's cache, read on the first request | System prompt, tools, and conversation history are inherited exactly |
| Session copied with `/fork` | The cache the original conversation built | The isolation instruction arrives as a message at the end of the copied conversation |
| Compaction | A previously cached prefix | The summarization call uses the same prefix-sharing approach |
| Resumed subagent | The cache warmed by its original run | The resumed run's first request can read it |
| Workflow fan-out of same-prefix agents | The prefix cached by the first agent | All agents but the first are held for up to 5 seconds by default |

Most of these cases are about content. A `/fork` copy places its new instruction last, so the original cache stays intact, and a fork changes nothing that it inherits.

The workflow fan-out is about timing. The agents already share a prefix, and the brief hold allows the first agent to cache it so that the first requests of the others can read it.

A newly started regular subagent is absent from the table. Because it has its own system prompt and tools, its prefix differs from the parent's, whereas a fork's does not.